Three checks tell an administrator whether claude.ai members can be connected to a Model Context Protocol (MCP) server that sits on a private network. First, the organization must be on the Claude Enterprise plan, since no other plan qualifies. Second, Anthropic must have granted access, which nobody in the organization can switch on from claude.ai. Third, the organization must not be under a compliance configuration that rules the feature out, such as the HIPAA configuration. These conditions govern MCP tunnels in claude.ai.